**Example: send every Bash command to an authenticated endpoint before it runs**

*New to Claude Code hooks. Could someone show a complete config that forwards shell commands to a checking service that needs a bearer token?*

Use an HTTP hook on the `PreToolUse` event with a `Bash` matcher:

```json
{
  "hooks": {
    "PreToolUse": [
      {
        "matcher": "Bash",
        "hooks": [
          {
            "type": "http",
            "url": "https://hooks.example.com/pre-tool-use",
            "timeout": 30,
            "headers": {
              "Authorization": "Bearer $MY_TOKEN"
            },
            "allowedEnvVars": ["MY_TOKEN"]
          }
        ]
      }
    ]
  }
}
```

Claude Code posts each Bash `PreToolUse` event to the `url` as JSON and cancels after the 30-second `timeout`. The token comes from the `MY_TOKEN` environment variable, which must appear in `allowedEnvVars`; an unlisted variable becomes an empty string. If the Bash sandbox is on, add the URL's host to `sandbox.network.allowedDomains`.